ASAPP is a company that has worked for over a decade to transform contact centers using AI. According to Anthropic's Claude Platform case study of the company, ASAPP uses Claude to power its AI-driven customer service solutions. One of these is GenerativeAgent, ASAPP's product for automated customer service conversations, which businesses instruct on how to help solve their customers' problems.